**Briefing: Fraud Programs, Monitoring, People and the Close as Entity-Level Controls**

*Subject.* This briefing covers part of the audit-support skill in Anthropic's finance plugin, published in the knowledge-work-plugins repository. The skill supports SOX 404 compliance, under which management assesses how effective its internal controls over financial reporting are.

*Definition.* Entity-level controls are one of the common control types that the skill describes. It treats a control as entity-level when the control is broad, operates at the level of the organization and affects more than one process.

*Fraud and monitoring.* Three of the skill's examples concern detecting problems and watching over other controls. The first is fraud risk assessment, listed together with anti-fraud programs. The second is a whistleblower or ethics hotline. The third is management's monitoring of control effectiveness.

*People and the close.* Two further examples concern who prepares the financial reports and how each period ends. Financial reporting competence counts as an entity-level control, and the skill breaks it into staffing, training and qualifications. The period-end financial reporting process counts as well, with close procedures and GAAP compliance reviews named as its contents.

*Use.* A team that is documenting its controls can check its list against these five items and place any match, such as a hotline or a set of close procedures, in the entity-level category.

*Limits.* The skill does not provide audit or legal advice. It states that qualified financial professionals should review all testing workpapers and assessments, and that "significance" and "materiality" are context-specific concepts ultimately assessed by auditors.